The file that comes out of Anthropic's `market-researcher` managed-agent template is `./out/primer-<sector>.docx`, with the sector's name filling the `<sector>` placeholder. A `.pptx` file is added only when slides are requested. Among the template's three leaf workers in the anthropics/financial-services repository (`sector-reader`, `comps-spreader` and `note-writer`), the one responsible for producing these files is `note-writer`.